For voice turns, time to first visible output has a narrower meaning in the `/claude-api latency-optimize` workflow than it does elsewhere. The general definition ends at Claude's first text or tool call, after any thinking. In a voice application the clock runs to the first text only, because a tool call isn't speech. This is the wait that usually matters for a voice turn, and the workflow states it as an assumption.